Olu has updated Claude Code twice this morning and restarted it each time, yet Sonnet 5.5 still rejects his requests with `"thinking.type.enabled" is not supported for this model`. He assumes the updater is broken.

His release channel is the thing to check. The error means the installed Claude Code is older than the minimum for the selected model, which for Sonnet 5.5 is v2.1.284. On the stable release channel, updating doesn't move an install past the newest stable release, and that release can still be older than the version a new model needs. Repeating the update on that channel leaves him below the minimum.

To clear the error, Olu moves to the latest channel, then runs `claude update` and restarts Claude Code. If he can't upgrade, he can run `/model` and select Opus 4.6 or Sonnet 4.6.